**Connecting the gateway to an Entra tenant by certificate**

A Microsoft Entra tenant can authenticate the Claude apps gateway through certificate credentials, with no client secret involved. On Claude Code v2.1.284 or later on the gateway server, `gateway.yaml` needs the tenant's issuer URL, the application ID, the `private_key_jwt` method, and the key and certificate loaded from mounted files:

```yaml
oidc:
  issuer: https://login.microsoftonline.com/<tenant-id>/v2.0
  client_id: <application-id>
  token_endpoint_auth_method: private_key_jwt
  client_assertion:
    private_key_pem: ${file:/etc/gateway/idp-client.key}
    certificate_pem: ${file:/etc/gateway/idp-client.crt}
```

No `client_secret` appears, since setting one here blocks startup. The block holding the two PEM values is `client_assertion`.